**Q: My MCP client finished the OAuth login and got an access token back. Can I just append it to the server URL as a query parameter?**

No. In Model Context Protocol (MCP) authorization for HTTP-based transports, the token never goes in the URL. After your client exchanges the authorization code, the authorization server's token endpoint returns JSON like this:

```json
{
  "access_token": "eyJhbGciOiJSUzI1NiIs...",
  "token_type": "Bearer",
  "expires_in": 3600,
  "scope": "mcp:tools"
}
```

Take the `access_token` value and send it in the `Authorization` header:

```http
Authorization: Bearer eyJhbGciOiJSUzI1NiIs...
```

That header belongs on every HTTP request your client makes to the MCP server, not only the first one. The authorization server can also choose to include a refresh token in its response.